**What do I pass to the table function in build-dashboard, and how do some columns get formatted values?**

The function is `renderTable(containerId, data, columns)`, from the build-dashboard skill in the data plugin of Anthropic's anthropics/knowledge-work-plugins repository. You give it the id of the container element, the rows, and a list of column definitions. Every column has a `field` (the row property to read) and a `label` (the header text), and may also have a `format`. When `format` is present, the cell value passes through the skill's `formatValue` helper. Without it, the raw value is shown:

```javascript
const value = col.format ? formatValue(row[col.field], col.format) : row[col.field];
```

The function assembles an HTML string that starts with `<table class="data-table">` and writes the finished table into the container with `container.innerHTML = html`.